After rewording a system prompt or changing a tool list in a Claude Managed Agents definition file, there is no separate update command to learn. The developer repeats the command that created the resources, which asked before creating them the first time. What keeps the repeat from producing duplicates is a lockfile of IDs that sits next to the files and gets committed with them in a repo. The lockfile is `claude-lock.json`, and the command, from `ant` CLI 2.18.0 or later, is `ant apply`.